A market research dashboard shows a timeline of what Claude did while answering. Its C# renderer handles text and tool calls, and the developer wants a checklist so that no kind of item in a beta Claude API reply is skipped by accident.

Replies from `client.Beta.Messages` in the Anthropic C# SDK hold `BetaContentBlock` items. This union type has 18 variants, each narrowed by a method named `TryPick` plus the variant name, such as `TryPickToolUse`:

1. `Text`
2. `Thinking`
3. `RedactedThinking`
4. `ToolUse`
5. `ServerToolUse`
6. `WebSearchToolResult`
7. `WebFetchToolResult`
8. `AdvisorToolResult`
9. `CodeExecutionToolResult`
10. `BashCodeExecutionToolResult`
11. `TextEditorCodeExecutionToolResult`
12. `ToolSearchToolResult`
13. `McpToolUse`
14. `McpToolResult`
15. `McpToolListing`
16. `ContainerUpload`
17. `Compaction`
18. `Fallback`

The timeline should not display the `Content` of a `Compaction` block, because it can hold secrets.